**Drafting the ticket for the cloud team**

Samira's archive-digitizing project is stalled. The command that connects her Google Cloud project to Anthropic fails with "do not belong to a permitted customer", and the central cloud team wants a specific request before it changes anything.

She is linking the project in Claude Platform's Verification Portal, and a domain-restricted sharing policy, which limits IAM grants to the organization's members, is blocking her. The sequence is:

1. Ask the Google Cloud organization admins to let this project grant a role to Anthropic's verifier service account. The command names that account.
2. Allow up to 15 minutes for the policy change to apply.
3. Run the command again.

Some policies can allow only whole organizations. If hers is one, Samira asks her Anthropic account team for the ID to allow.